**Briefing for a new teammate: the Claude Fable 5.2 and Claude Mythos 5.2 pair**

You will see two model IDs with the 5.2 version number on the Claude API: `claude-fable-5-2` and `claude-mythos-5-2`. Their capabilities are the same. What separates them is who can use them. Any customer on the Claude API can use Claude Fable 5.2, whereas Claude Mythos 5.2 is for organizations verified through one of Anthropic's verification programs, such as the Cyber Verification Program.

Claude Fable 5.2 targets demanding reasoning and long-horizon agentic work, but it isn't the default starting point. Most workloads should begin on the latest Claude Opus model. Run your evals there, raise the effort, and run them again. If a Claude Opus model at higher effort still misses your requirements, that is the signal to move to Claude Fable 5.2.

The two models share one specification:

| Property | Claude Fable 5.2 and Claude Mythos 5.2 |
| --- | --- |
| Context window | 1M tokens, both the default and the maximum |
| Max output | 128k tokens |
| Thinking | Adaptive thinking, always on |
| Control over thinking depth | The effort parameter |
| Tokenizer | The one introduced with Claude Opus 4.7 |

Two rows deserve a second look. Since 1M tokens is the default as well as the maximum, there is no larger window to opt into. And since adaptive thinking is always on with these models, a request that needs shallower or deeper reasoning gets it through the effort parameter.